**Keeping a Zoom app from being disabled**

Robust error handling and graceful retry logic protect a Zoom integration from a specific consequence: Zoom may disable an app that keeps producing many errors relative to the number of requests it sends. The warning concerns a ratio that is consistently high. The partner-built Zoom plugin in anthropics/knowledge-work-plugins covers the risk in its API Architecture guide under the heading High API Failure Rates, where the measure is called the error-to-request ratio.